Yusuf is a front-end developer hand-editing a custom Claude Code theme. He changed two colors in his file under `~/.claude/themes/`, but only one took effect, and the other stayed as it was.

The likely reason is a typo. Claude Code ignores unknown tokens and invalid color values in a theme's `overrides` object, the map from color token names to colors. Yusuf should check the token's spelling and confirm that the value uses one of five accepted formats: `#rrggbb`, `#rgb`, `rgb(r,g,b)`, `ansi256(n)`, or `ansi:<name>`. In the last format, `<name>` is one of the 16 standard ANSI color names, for example `red` or `cyanBright`.

```json
{
  "overrides": {
    "claude": "#bd93f9",
    "error": "ansi:red",
    "success": "ansi:cyanBright"
  }
}
```